**Q: My understanding is that the Claude apps gateway Terraform module for AWS won't apply if the gateway config still has placeholders in it. Is that right?**

A: That's right. The module in `examples/gateway/aws/terraform` of anthropics/claude-code reads `../gateway.yaml`, the gateway's config file, and a Terraform precondition enforces that no `REPLACE_ME` remains in it. The file has to exist and be fully filled in before you apply.

Create it from the template while in the `terraform` directory, then replace every `REPLACE_ME`:

```bash
cp ../gateway.yaml.example ../gateway.yaml
```

Your filled-in `gateway.yaml` is gitignored. The file committed to the repository is the template, `gateway.yaml.example`.